A script that loops over the flagged messages of a Safety Case on Claude Platform cannot use one fixed set of headers if its key can read user-profile messages. It has to decide per message. When the message was sent with a user profile, the read in the Safety Cases API (beta) must name that exact profile, or it fails with 404. When there is no user profile, naming any profile fails with 404 too. The header that holds the profile's ID is `anthropic-user-profile-id`.